Anthropic's application ID, `c2995f31-11e7-4882-b7a7-ef9def0a0266`, is the last thing to remove when Claude for M365 Bedrock access moves to your own Microsoft Entra application. Wait until the regenerated manifests have reached your users, then delete the ID from the AWS identity provider's client ID list and from the role's trust policy. Any user whose connection still renews through Anthropic's application is logged out by the add-in at the next renewal. That person then signs in again, this time through your application.